**Why to connect only trusted apps to Claude**

Text crafted to mislead Claude can sit inside a file that comes from a connected app. The precaution is to limit your connections to apps that have your trust. The warning applies when Claude pulls in a file, such as a contract or a report, using the beta feature known as file transfers with connectors.